**`AssistantMessageParam` inside a `MessageParam` literal (Claude API, Go v2)**

`anthropic.AssistantMessageParam` describes an assistant turn in v2 of the Claude API Go SDK, which uses API version `2026-10-21`. In a struct literal, a pointer to it goes in the `OfAssistant` field of the `MessageParam` union. `Role` is left out, since every role type marshals its own role into the JSON.

```go
anthropic.MessageParam{OfAssistant: &anthropic.AssistantMessageParam{
	Content: blocks,
}}
```

In v1 the same literal set `Role: anthropic.MessageParamRoleAssistant` and `Content: blocks` directly on `MessageParam`.